An accounting app has a Cancel button on its assistant, and a user presses it while a long ledger reconciliation is underway. The developer wonders what to store in the chat history before shutting the session down.

The reconciliation is an async tool call on the Claude Messages API, meaning that the app answered it immediately with a `tool_result` of `status: "running"` and owes a later result. What to do depends on one question: can the app still send the call's real outcome? If the job survives and the app will deliver its result later, the call can stay open. If not, the app should end the call by adding a `tool_result` with status `failed` to `messages`. Without that, the latest result keeps saying `running`, and Claude might wait for something that never comes when the conversation is sent again.